**Q: How is Claude supposed to use the published literature to gauge what "high impact" means in my field?**

Phase 8, "Literature Benchmarking," of the Optimization Function Selection reference instructs Claude to benchmark impact in your area with PubMed. The reference belongs to the scientific-problem-selection skill in Anthropic's bio-research plugin, and it calls for three kinds of search. Impact exemplars are papers you consider high-impact; Claude examines their implicit or explicit evaluation framework, how they scored on its axes and what made them successful. Analogous projects use similar approaches or systems, and the questions are how they were evaluated, what impact they achieved and what their framing teaches. Field expectations cover whether basic science papers are common, whether technology development is valued and what level of impact is "good enough."